**How do I look up what's stored on a user profile in the Claude API if I have its ID?**

Send a `GET` request to `/v1/user_profiles/{user_profile_id}`. This is the Get User Profile endpoint, and its job is to fetch one profile by ID so that you can check the details saved for it. A user profile is a record of an entity that your platform serves through the API, for example one of your product's end-users. The endpoint is listed in the beta part of the Claude API reference.

```bash
curl https://api.anthropic.com/v1/user_profiles/$USER_PROFILE_ID \
    -H 'anthropic-version: 2026-10-21' \
    -H "Authorization: Bearer $ANTHROPIC_API_KEY"
```

The profile comes back as a JSON object.